**Lab exercise: complete the Python browser agent**

*Setup.* This exercise uses the beta browser toolset in Anthropic's Python SDK. The shortest route to a working agent is a driver from a provider, a class that operates the browser on Claude's behalf. With one, the agent is a few lines long. `example_browser_provider` and `ExampleBrowser` are made-up names. Substitute a real provider's package and driver class, and set them up as that provider's docs describe.

*Task.* Write a program that asks `claude-opus-5-6` to open example.com and report its heading, printing each message. Decide three things: which method starts the loop, what goes in `tools`, and how far the `for` loop is indented.

*Solution.*

```python
from anthropic import Anthropic
from example_browser_provider import ExampleBrowser  # made-up provider

client = Anthropic()
with ExampleBrowser() as browser:
    runner = client.beta.messages.tool_runner(
        model="claude-opus-5-6",
        max_tokens=1024,
        tools=[browser],
        messages=[
            {"role": "user", "content": "Open example.com and tell me its heading."}
        ],
    )
    for message in runner:
        print(message)
```

*Marking notes.* The method is `client.beta.messages.tool_runner(...)`. It creates the tool runner, which can run the agentic loop for a browser or computer toolset agent. The TypeScript SDK spells the same method `client.beta.messages.toolRunner({...})`. The `tools` list holds `browser`. The driver is opened as a context manager, and both the runner's creation and the `for message in runner:` loop sit inside the `with` block.

*Follow-up question.* Where do this program's requests go? `Anthropic()` calls the Claude API, as `new Anthropic()` does in TypeScript. Running the agent on a different supported platform means creating that platform's SDK client instead.